**Q: I've got a stray `ANTHROPIC_API_KEY` in my environment, but my Anthropic Terraform provider block sets `profile`. The profile wins, right?**

A: Right. A block that sets `profile` uses that profile and ignores both `ANTHROPIC_API_KEY` and `ANTHROPIC_AUTH_TOKEN`. The value is the name of an `ant` CLI profile or a workload identity federation profile. It conflicts with `api_key`, `auth_token`, and `base_url`. Both `profile` and `base_url`, the API base URL that `ANTHROPIC_BASE_URL` can also set, apply only when `platform` is `anthropic`.

```terraform
provider "anthropic" {
  alias           = "research"
  organization_id = "00000000-0000-0000-0000-000000000000"
  profile         = "research" # ant auth login --profile research
}
```